At a university lab, a research coordinator's batch export stalls on two items: an enormous measurements spreadsheet and a meeting document that someone threw away last week. The retry queue keeps picking them up.

The Compliance API's Download Code Artifact Content endpoint (`GET /v1/compliance/apps/code/artifacts/{artifact_id}/content`) answers both with `422`, using different error codes. `document_too_large` means the export of a Claude Doc or Claude Sheet is over 16 MiB. The spreadsheet should leave the queue, since this error is not to be retried.

`document_unavailable` means there is nothing to export. For a Claude Doc, Claude Docs has no document it can export, for example because the Doc has no text tab or is in the trash. For a Claude Sheet, nothing can be returned as an .xlsx file, for example because it is in the trash. Retrying will not help unless that condition changes.